**Is `coworkEgressAllowedHosts` still the key for limiting network access? And does it cover all of the app's traffic?**

The name changed, and the key does not cover everything. In Claude Desktop on 3P (third-party deployments), it is `allowedEgressHosts` from version 19.28495.0. Earlier versions call it `coworkEgressAllowedHosts`, and later versions read both names. It is an array of objects, available since 1.2581.0, listing the hosts that chats, tasks and Code's sandbox may reach. An empty list allows none, and unset usually allows none.

Web search, models, MCP servers and EDR fall outside it. A plugin's command-line tools can still reach the hosts that the plugin lists, and in Code web fetch is not limited to this list.